**Q: Java dev. `client.beta` shows up in every Claude example I find, but where is it in my SDK?**

In the Claude Java SDK it is written as a call: `client.beta()`. This is the beta namespace, the part of the client that calls the Claude API with beta features enabled. Beta features are experimental ones that aren't yet part of the standard API. The spelling follows the language:

| SDK language | Beta namespace |
| --- | --- |
| Java, Rust | `client.beta()` |
| C#, Go | `client.Beta` |
| PHP | `$client->beta` |
| Default form, as in Python | `client.beta` |

A Python sample that starts with `client.beta.messages.create(...)` is therefore going through the same namespace that you reach with `client.beta()`. Whatever the language, the features behind it may have breaking changes with notice, or be deprecated or removed.